The fields `stop_details` and `usage.iterations` separate the causes of a refusal that survives server-side fallback, the Claude API beta that retries refused requests on another model. Check the causes in this order, from most to least likely:

1. A fallback model declined as well.
2. The recommended model was rate limited or overloaded.
3. The refusal category is excluded.
4. `"default"` had no recommended model that you can access.
5. A message thread skipped a fallback model.
6. The request has a schema.
7. A tool call was streaming.